Making docs, files or data browsable as context, and offering a canned workflow such as "/summarize-thread", are jobs that an MCP server can handle without writing another tool. The first is set off by the host app rather than Claude, and the second by the user typing a slash command. Anthropic's `build-mcp-server` skill observes that the majority of servers begin with tools and never go further, yet it lists these options to keep developers from rebuilding them. The primitives are called Resources and Prompts, respectively.